The new hire at a wedding-planning startup clones the C# seating-chart assistant, runs it, and gets a 401 error from the Claude API. A teammate runs identical code successfully, with no API key set in the code or in the environment.

A 401 is what the API returns when a call arrives without a credential. The line in question sets none:

```csharp
AnthropicClient client = new();
```

That line is valid in the Anthropic C# SDK, because setting `ApiKey` or `AuthToken` is optional. The client can find a credential on its own from a CLI sign-in or from Workload Identity Federation. The teammate had signed in through the CLI earlier, and her client found that credential.

The new hire can complete a CLI sign-in too and leave the code alone. Alternatively, he can supply a Developer API key through `ApiKey` or the `ANTHROPIC_API_KEY` environment variable.